**Q: I've opened a session stream. Is it a channel I range over?**

*First week with Claude Managed Agents in Go. I have the `stream` value from `StreamEvents` and assumed `for ev := range stream` would do it.*

The Anthropic Go SDK uses an iterator style instead. Call `stream.Next()` as the loop condition, fetch the event with `stream.Current()`, and check `stream.Err()` once the loop has ended:

```go
stream := client.Beta.Sessions.Events.StreamEvents(ctx, session.ID, anthropic.BetaSessionEventStreamParams{})
defer stream.Close()

for stream.Next() {
    current := stream.Current()
    handle(current) // your own function
}
if err := stream.Err(); err != nil {
    panic(err)
}
```

If you write a helper such as `handle`, give its parameter the type `anthropic.BetaManagedAgentsStreamSessionEventsUnion`. Every event streamed from a Managed Agents session has that type, whatever kind of event it represents.